**Troubleshooting trusted organizations for Managed Agents sandboxes**

In Claude Managed Agents (beta), the trusted organizations list lets another organization's access tokens and API keys work in your `limited` cloud sandboxes as those of the session's organization do. The session's organization is the one that runs the session.

**The list isn't available to us.** It is unavailable when the session's organization has HIPAA readiness turned on, is on Claude Platform on AWS, is on Claude Models on Google Cloud (Anthropic managed), or belongs to a K-12 school or district. Any one of these is enough, and the remedy is to move the calls out of the sandbox.

**We don't know who should add the entry.** Someone with the admin role in the session's organization does it, on the Claude Console Security page under **Trusted organizations for sandboxes**. Up to 20 organization IDs fit. The other organization takes no action.

**We added the ID, but a running session behaves as before.** Sandboxes that are already running don't pick up the change. Start a new session.

**We may have entered the wrong ID.** Call the Claude API with the key from outside the sandbox and read `anthropic-organization-id` in the response headers. That value identifies the owner. Compare it with the entry you added and with your own Organization ID in Organization settings. Skip this test for any token sent to a `/v1/claude_code/routines/` URL, because a valid request starts a routine run.

**The organization is trusted, yet we were told to move some calls anyway.** Two groups stay outside trust: calls that fail with a key from any organization, and calls that trigger a Claude Code routine in another organization. A trusted organization's routine token still counts as another organization's key.